`workspace_id` is the only path parameter of the Claude API's Get Workspace endpoint, which retrieves one Workspace in an organization. Its type is string, and its value is the ID of the Workspace. It fills the final segment of the URL:

```
GET /v1/organizations/workspaces/{workspace_id}
```

For a Workspace whose ID is `wrkspc_01AbCdEfGhJkLmNpQrStUvWx`, the path becomes `/v1/organizations/workspaces/wrkspc_01AbCdEfGhJkLmNpQrStUvWx`.